Claude for Microsoft 365, Anthropic's set of add-ins for Excel, PowerPoint, Word and Outlook, keeps conversations that persist with each file. Closing the sidebar where the conversation takes place does not end it. A user can shut the sidebar, reopen it the next day and pick up where the work left off, continuing either with the keyboard or by voice.